**Q: Why can't I just recreate a production bug on my laptop?**

Sometimes you can, and local reproduction lets you set breakpoints and step through the code as it executes. The catch, as Anthropic describes it in its October 2025 article "Fix software bugs faster with Claude," is that many production issues appear only under specific conditions: combinations of system load, third-party behavior and real user data that staging environments can't replicate. Anthropic singles out performance problems and race conditions (bugs that depend on the timing of concurrent operations), saying they "behave completely differently under artificial test conditions."